**An audit done without the answer key**

Without access to the answer key (`ANSWER-KEY.md`) or to the single-loop end state (`single_loop/`), Claude Code worked through the runbook prompt on the made-up Tamberwick Home support desk on 2026-10-08. The model setting was `KIT_MODEL=claude-opus-5`, the rep count was two per variant, and the harness reported no errors. That session is the recorded example run of Anthropic's single-agent-loop-kit, kept in the repository `anthropics/single-agent-loop-kit` under `examples/support-desk/example-run/`.